Which request fields does the Claude for Foundation Models Swift package (beta) actually send to the Claude API? The answer depends on the selected model, since a field the model refuses causes a hard error. To avoid that, the package needs to know whether the model takes sampling parameters, which effort levels it allows, and whether it supports adaptive thinking, structured output and image input. That information comes from the capabilities declared on the `ClaudeModel`, the type that holds model identifiers for `ClaudeLanguageModel`.